**Installing a plugin from a zip over HTTPS**

A plugin distributed as a zip file at an HTTPS address can be installed through `Settings` in the Claude Agent SDK for TypeScript, starting with release 0.3.224. The config gives the address in `url`, and it may add `sha256`, which is optional. The variant that selects this install method is `source: 'archive'`.

```ts
{ source: 'archive', url: 'https://example.com/my-plugin.zip' }
```